A bakery owner receives three bullet points describing the test set for her Claude-powered cake-ordering bot: flavors, pickup times, pricing. The underlying messages came from the bot's live conversation logs, and she has read none of them.

Bullet points are not enough for input review in the `/claude-api build-eval` workflow. The inputs of an eval (the examples that the app is run and graded on) are reviewed by reading the actual cases, not a summary. The developer hands over the messages themselves and asks three things:

- Are these representative of what the app actually sees?
- Are obvious cases missing?
- Are there cases here that don't matter?

Because these inputs were sourced from production data, the same review covers one more point: the owner confirms that she is comfortable with this exact set living in the repo.